`version`, an attribute exported by `anthropic_beta_agent` in the Anthropic Terraform provider (beta), is there for pinning. A Claude Managed Agents agent bundles a model, a system prompt, and tools, and it is versioned on the server. Every change to the resource publishes a new version. For a resource labeled `assistant`, an output can expose the attribute:

```hcl
output "agent_version" {
  value = anthropic_beta_agent.assistant.version
}
```